An audit methodology specialist read about a firm automating rejection emails and wants to know what it planned next. Anthropic's case study on Armanino answers briefly. After the firm launched its Claude-powered document request tool, which explains to clients why submitted documents are incorrect, Armanino's AI lab was already working on new features to support testing and documentation workflows. AJ Yawn, Partner in Charge for Product and Innovation, said, "This is really just the start for us." The specialist should treat those features as work in progress at the time of the case study, which described them as underway.